**Two layers of roles for one person**

A language-learning app has a backend engineer who works on both the tutoring feature and the grading feature, each kept in its own area of the company's Claude account. The engineering manager tracks access in a spreadsheet with a single "role" column, and one value cannot describe what the engineer holds.

In a Claude Console organization, which is the kind used for building with the Claude API, roles come in two layers. Each member has exactly one organization role, such as admin or developer. The member also has a role in each workspace they can use. A workspace is a division of the organization in which requests to Claude run.

The spreadsheet needs one column for the organization role and another for each workspace. This engineer might be a developer in the organization, with one workspace role for tutoring and one for grading.